An engineer at a logistics company is starting an internal assistant that will refactor routing code and draft technical reports. Four Claude models are on offer, and she has no test results yet to tell her which one to pick.

On Claude Platform, the advice for anyone unsure is to begin with Claude Opus 5.6, the recommended starting point for most workloads. It also matches her project: Claude Opus 5.6 is aimed at complex projects, specifically long-running agentic coding and knowledge work. Its price is $4 per input MTok and $20 per output MTok, where MTok means one million tokens. In a Messages API request she selects it with the ID `claude-opus-5-6`, shown here with the Python SDK:

```python
import anthropic

client = anthropic.Anthropic()
message = client.messages.create(
    model="claude-opus-5-6",
    max_tokens=1024,
    messages=[{"role": "user", "content": "Outline a refactor of our routing module"}],
)
```